**An error and an edit lead to the same move**

Two unrelated-looking situations arise with async tools on a Claude Messages API message thread (beta header `message-threads-2026-08-12`). In one, a tool result bounces with a 404 `thread_not_found`. In the other, you leave a response out and must alter the `user` message sent most recently, which is impossible through further requests because threads are append-only. Both depend on the history your code keeps, with the edit applied there in the second case. Both end in a new thread built from that history: a replay.